**Content that keeps arriving after a checkbox is cleared**

Tool arguments can keep reaching an OpenTelemetry collector from a Cowork cloud session after an admin clears **Tool inputs** and saves. A cloud session or chat that stays in use doesn't pick up the change. The new selection reaches it once it has stopped running, and afterward its events hold only the content that is still selected. If the admin selects **Tool inputs** again, that content returns on the same timing. This is how the Content capture checkboxes treat already started chats and cloud sessions in Cowork monitoring (Team and Enterprise plans, in organizations that have the checkboxes).